Error handling for a request that deletes an RBAC Group's Claude Code managed settings has two kinds of failure to cover. The general HTTP errors can occur here as with any method. In addition, this endpoint of the beta Claude Code Managed Settings API, limited to Claude Enterprise organizations, has its own codes, such as `settings_history_limit_exceeded`. A client finds one of those codes in the response body at `error.details.error_code`.